**Our product launch wrapped up and nobody uses #launch-planning anymore. Claude was active there. Is this a case for removing it from Claude Tag, and will the team lose the chat history?**

Yes, it fits. Retiring a Slack channel that used Claude is one of the two situations that removal is meant for. The other is no longer needing a channel's sessions or memory.

The Slack history is safe. Removal deletes data from Claude Tag only, including the channel's settings, sessions, and memory. It doesn't delete, archive, or change the Slack channel or any message in it. The Claude Tag deletion is permanent, so export any session transcripts you want first. To script the removal, use the Claude Tag API, a beta for Claude Enterprise organizations only.